**Q: The channels my daily-brief agent reads are sensitive. How do I set up Slack so the bot that reads them isn't also able to post in them?**

Use two Slack apps. By default the daily-brief Managed Agents quickstart (anthropics/claude-quickstarts) uses one bot token, which can post to any channel the bot has joined, including those it reads. For sensitive source channels, the README recommends splitting the job: a read-only app for the channels being read, and a second app with the `chat:write` scope that is invited only to the destination channel. Store the two apps as two credentials in the vault, the resource that holds the agent's Slack and GitHub credentials.